In the README of a houseplant-identification bot, a contributor wrote that "the platform only lets the agent visit approved websites." The maintainer checked the configuration and found the networking mode set to `unrestricted`, so the sentence had to go.

In a Claude Managed Agents (beta) cloud environment, `unrestricted` lets code in the sandbox send requests to any host on the internet, with one exception: hosts on a general safety blocklist. A blocklist names what is forbidden, and this one is not an allowlist. It does not limit which other sites the agent reaches, or what the agent does once it gets there.

To make the README's claim true, the project needs `limited` networking with its own host list:

```json
{
  "type": "limited",
  "allowed_hosts": ["api.example.com"]
}
```

`unrestricted` is meant only for agents whose sites cannot be listed in advance.